**Where do the secrets for my MCP tools live with Claude Managed Agents on Amazon Bedrock? I went looking for credential vaults and came up empty.**

They live in the gateway. Credential vaults are not available in Claude Managed Agents on Amazon Bedrock (beta). On this platform an MCP server is an Amazon Bedrock AgentCore Gateway, and the gateway holds the credentials for its tools.

Two related details change from the Claude API guides. You name the MCP server by the gateway's Amazon Resource Name (ARN) instead of by a URL. The gateway also sets the tool names, so use the names it assigns when you refer to those tools. Access to the tools is controlled by the session's IAM role and the gateway's own authorization.